**Questions and answers on the Jordan & Casey Miller sample**

*What is it?*
"Quarterly Review Prep — Jordan & Casey Miller" is a fictional client document stored at `skills/onboarding/references/miller-demo.md` in the GitHub repository anthropics/claude-for-financial-advisors, home of Anthropic's Claude for Financial Advisors plugin. It illustrates the output of the `/pre-meeting` skill for a real household after the advisor's systems are connected.

*What does it say about the household?*
The Client Snapshot lists Jordan (61) and Casey (58) Miller, clients since 2016, with $2.41M in assets under management across 4 accounts. Their risk profile is Moderate (60/35/5 target), and the upcoming date shown is Jordan turning 62 in March. With an actual client, this block is pulled from the CRM: Redtail, Wealthbox or Salesforce.

*How is unfinished business tracked?*
Since We Last Met is a table of item, owner and status. The advisor owns two open items, an umbrella liability quote and 529 options for a new grandchild. The Millers' beneficiary update on the rollover IRA is marked done (7/18). On a real client, open items come from the CRM task list and correspondence comes from email.

*How are planning ideas presented?*
Planning Opportunities frames them as things to discuss, model or flag. The sample has four: rebalancing, a partial Roth conversion, 529 funding and Casey's age-59½ milestone. It closes with a snapshot from the planning platform giving the date the plan was last updated, net worth, probability of success and goals.